**We launched Claude Enterprise last month and the questions all land in my inbox. What support should we have in place?**

Anthropic's Claude Enterprise Administrator Guide recommends five ongoing internal channels. Open a dedicated Slack or Teams channel where people post Claude questions and tips. Hold weekly office hours staffed by power users or champions, the enthusiastic early adopters who help drive adoption on their teams. Integrate with your IT helpdesk so that access and technical issues go there. Run monthly user group meetings where people share best practices. Finally, give developers their own Claude Code support channel for developer-specific questions, separate from the general Claude channel.